**The `server/discover` response and extensions**

The `server/discover` response is where a Model Context Protocol (MCP) server advertises extension support in protocol version `2026-07-28` and later. Supported extensions appear under `result.capabilities.extensions`, keyed by identifier. This example lists the UI extension with no settings and also includes `resultType`, `supportedVersions`, `ttlMs`, `cacheScope` and server info in `_meta`:

```json
{
  "jsonrpc": "2.0",
  "id": 1,
  "result": {
    "resultType": "complete",
    "supportedVersions": ["2026-07-28"],
    "capabilities": {
      "tools": {},
      "extensions": {
        "io.modelcontextprotocol/ui": {}
      }
    },
    "_meta": {
      "io.modelcontextprotocol/serverInfo": {
        "name": "ExampleServer",
        "version": "1.0.0"
      }
    },
    "ttlMs": 3600000,
    "cacheScope": "public"
  }
}
```